**Handling `requires_action`: the two client responses**

`requires_action` on a Claude Managed Agents session (beta header `anthropic-beta: managed-agents-2026-04-01`) means the session is waiting on the client, and the agent has not finished. The client has two kinds of response, both POSTed in an `events` array to `/v1/sessions/$SESSION_ID/events`. A `user.tool_confirmation` event allows or denies a tool call paused with `"evaluated_permission": "ask"`. A `user.custom_tool_result` event supplies the output of a custom tool, which is a tool that the client runs.